The Claude Cookbooks repository (anthropics/claude-cookbooks) keeps the outputs of its notebooks on purpose. Its CONTRIBUTING.md states this in a note: "Notebook outputs are intentionally kept in this repository as they demonstrate expected results for users." Outputs found in the repository's notebooks are therefore a deliberate part of the material and not leftovers.